A developer who uses one of Anthropic's pre-built Agent Skills and also a custom Skill of their own does not need two integration patterns on the Claude API. Either sort of Skill (a reusable package of instructions and resources for Claude) is supported, and the mechanism is the same. In a Messages API request, the developer identifies every Skill by two values, `type` and `skill_id`, and puts them in `container.skills`.